A warehouse-inventory agent on Claude Haiku 5.5 shortens its history whenever a token counter crosses a limit. Sometimes the counter trips just after the model asks for a stock lookup, before the lookup has returned, and the cleanup removes that turn's reasoning.

That moment is the middle of a tool round: the assistant turn holds a `tool_use` block that is still waiting on its `tool_result`. A conversation on the Claude API should never be compacted there. Haiku 5.5 is a model with preserved thinking, and the waiting assistant turn has to go back to the API with its thinking intact.

The developer moves the trigger. When the limit is reached during a lookup, the agent runs the tool, sends the `tool_result` along with the untouched assistant turn, and compacts only once no tool call is left unanswered.